# Timeline: which moments in a customer's EFS lifecycle send an event

When a platform offers Enterprise Frontier Safeguards (EFS) on Claude Platform, each customer's user profile carries `programs.efs.status`, which is `pending`, `active`, or `rejected`. The webhook event `user_profile.program_status_updated` means this standing might have changed. Following one customer shows which steps are announced and which are silent.

1. **The platform marks the customer.** The status changes to `pending`, and no event is sent.
2. **Anthropic decides.** An approval sends the event. A decline of a profile that has no EFS approval sends none.
3. **Features switch on.** After approval, the four entries in `programs.efs.features` usually become `active` within seconds for a customer the platform marked. A few minutes is also possible.
4. **Something is taken away.** Anthropic sends the event when a feature becomes `inactive` or when it withdraws approval.
5. **The platform ends EFS for the customer.** An event follows.
6. **The profile is deleted.** Deletion sends no event.

The event never states the new status. Its top level has `type` (`"event"`), an `id` beginning `whe_`, and `created_at`. Its `data` object has `type`, `user_profile_id`, `id`, and `organization_id`. The receiver takes `data.user_profile_id`, a value such as `uprof_011CZkZCu8hGbp5mYRQgUmz9`, and retrieves the profile with `GET /v1/user_profiles/{id}`.

Delivery gaps can silence any step. A change made before the webhook endpoint is registered, or while it's disabled, goes unannounced, and so does a change whose last delivery retry fails. A scheduled check of the profiles catches these cases along with the silent steps above.